**Q: First time calling Claude through Google Cloud's Vertex AI. What's the minimum I need to put in a request? I assume the length limit is optional.**

The length limit is required. Every request to Claude on Vertex AI must include four things:

- **Google Cloud credentials**, which authorize your request on Google Cloud.
- **Model**, the name of the specific model to use.
- **Messages**, a list containing the user's input text.
- **Max tokens**, which limits how many tokens the model can generate. Tokens are chunks of text such as whole words, parts of words, spaces, or symbols.

Send the request from your own server, because the credentials are secret and must stay out of client-side code.